Research Only mode is a way to run Claude's sample Clinical Trial Protocol skill without producing a draft. In this mode Claude can summarize its research and suggest a study design. It suits a team that hasn't chosen a design yet. The user asks Claude to use the skill in Research Only mode and can continue to a full protocol afterward.